Implementation time dropped from weeks to a few days, according to the Claude customer case study on Vanta, where speed of implementation was a critical factor in choosing a model. VP of Engineering Iccha Sethi put it this way: "Switching to Claude was easy. It took us less than a week to complete the process—from evaluation and testing to implementation—and the transition was seamless."